**sec-default in a plain `-p` run**

The sec-default mod in Claude Code normally writes a notice to both the transcript and the debug log when it holds a `tool.check` verdict over a plugin that a person installed. In a plain `-p` run, that notice appears in the debug log alone. The hold itself still applies: the call is denied, or asked about, and carries its own message.